**A coworker messaged me a `/plugin install <plugin>@<name>` line, and Claude Code answers `Marketplace "<name>" not found`. Shouldn't it look that name up in some central registry, like a package manager does?**

Claude Code has no such index. The part after `@` names a marketplace, meaning a plugin catalog, but doesn't say where it is hosted, and you haven't added that one. Names starting with `claudeai-` are the exception: those are hosted on claude.ai and can be added by name.

For any other name, ask your coworker for the source, which is a GitHub `owner/repo`, a git URL, or a path. Add it with `/plugin marketplace add <source>`, then rerun the install line. Because a marketplace someone sends you is third-party, review the plugin before installing it.